The `cold-start-interview` skill in the `legal-builder-hub` plugin asks one question about sources before its five practice questions: whether the user already has a list of community-skill registries they watch, or an allowlist or blocklist of skill sources their team uses. The user can paste the contents, share a file path, or say "no," in which case the default is added. When a registry or allowlist file is uploaded, Claude reads it, extracts the registry URLs and allowlist/blocklist entries, confirms what it found, writes `allowlist.yaml` and summarizes the result in the profile.